**Defined outcomes in sessions that run workflows**

A defined outcome, set on a Claude Managed Agents (beta) session with `user.define_outcome`, brings evaluation into the session, and dynamic workflow runs constrain its timing. Evaluation does not start during any period in which a run is running. The opening comes afterward: when the run ends, the server sends the agent an ending notice, the agent takes a turn on it, and that turn can start an evaluation.